**Smoke test: ask Claude one thing, print only the words**

*Need a quick Ruby check that our credentials work. One question in, plain text out.*

Send the request with `client.messages.create` from the Anthropic Ruby SDK, then loop over the reply's content and print the text blocks:

```ruby
require "anthropic"

client = Anthropic::Client.new

message = client.messages.create(
  model: :"claude-opus-5-6",
  max_tokens: 16000,
  messages: [{ role: "user", content: "What is the capital of France?" }]
)

message.content.each { |block| puts block.text if block.type == :text }
```

The request names the model (Claude Opus 5.6), a `max_tokens` limit and the list of messages. The reply's `content` is an array of block objects, not a string. Keep the `:text` check, because calling `.text` on a block that isn't a TextBlock raises NoMethodError.